**I tried to turn off the Compliance API and got a 400 back with `compliance_api_in_use`. Is my request malformed?**

That code points to a dependency and not to a formatting mistake. On the Claude API, a `disabled` request to `POST /v1/organizations/compliance_settings` that would turn the Compliance API off can be refused when your organization has a feature that requires the Compliance API. The refusal comes as HTTP 400, with `compliance_api_in_use` in `error.details.error_code` of the response body. Read the error message, because it says which feature needs the Compliance API. If you need help from there, contact Anthropic support.